`/permissions` in the Claude Code desktop app has no **Auto mode** tab, unlike the same command in the CLI. To change the rules and `environment` entries that auto mode's classifier uses to judge tool calls, edit the `autoMode` block in `~/.claude/settings.json` directly. In a local, WSL or SSH session, make the edit on the machine or WSL distribution where the session runs.